A price of $4.86 USD per research task bought a 57.7% average on 44 fully graded tasks in Anthropic's DeepResearch Bench II measurement. That spend was 2.9 times the cost of Claude Opus 5.5 at `medium` effort, for a score 1.9 points lower (95% interval -3.6 to -0.2). It was 4.3 times the cost of Claude Sonnet 5.5 at `high`, for a 0.5-point edge whose interval, -1.2 to 2.2, includes zero. The setting was Claude Fable 5.2 at `high`, run ahead of release on 46 tasks that excluded the four biology ones.